One host or IP address can be spelled in many ways, and a deployed check on where a model navigates has to recognize them, besides parsing addresses as a browser would. In the Anthropic Python SDK these are the requirements for a production `url_policy` on `browser_toolset_20260801`. The SDK itself ships no URL policy, and the sample allowlist function `example_policy` does not go this far. It also rejects a bare `localhost:3000`, having read the text before the colon as a URL scheme.